The scheduling tool at a secondary school has an internal API that lists rooms, teachers and class periods, and an MCP server sits in front of it behind the school's firewall. A developer wants an agent to draft next term's timetable from that data. She has started pricing a server to run the agent's tool calls, thinking that is the only way to get past the firewall.

That server isn't required. In Claude Managed Agents (beta), a session running in Anthropic's cloud sandboxes can reach a private MCP server through an MCP tunnel, which governs how Anthropic connects to MCP servers in your network. An MCP server fronting a database or an internal API behind your firewall is a typical target. Self-hosted sandboxes answer a different question, namely where the agent's code executes, so she can leave execution with Anthropic and set up only the tunnel.